A candidate reading this offer letter meets Position Details first, then Compensation, Benefits, Conditions of Employment, Employment At-Will and finally Acceptance. Ahead of them sit the letterhead, date, candidate address and greeting. Once the hiring manager has signed off, a last block lets the candidate sign, date and print their name. This is the layout of the offer letter template that belongs to the job-post-builder skill in Anthropic's Small Business plugin.